Replies started sooner, with no clear drop in quality, once the phrases "think hard" and "think carefully" were taken out of prompts in Anthropic's testing. The company now tells users to delete them. Its reason lies in how the model works: thinking is always on, and the amount of thinking is something the model settles itself, based on what was asked and on the chosen effort level. The model that this advice covers is Claude Opus 5.5.